**Token usage after migrating to Claude Sonnet 5.6**

Token usage should be compared on a few whole requests in every Messages API migration to Claude Sonnet 5.6. For code from Claude Sonnet 4.6, Sonnet 4.5, Sonnet 4, or Haiku 4.5, the checklist goes further. Budget for more text tokens and more image tokens, and update any code that rescales image coordinates. Relative to Claude Sonnet 4.6, Sonnet 4.5, and Sonnet 4, the same text produces about 30 percent more tokens.